**Q: My manager wants something to base ship-or-hold calls on for our Claude feature. Will `/claude-api build-eval` get us there, or does it only explain how evals work?**

It is aimed at the first. The goal of `/claude-api build-eval` is a runnable eval that you trust, built to the standard that it could be used to make deploy decisions. A document about evals is explicitly not the deliverable. What you end up with executes: it takes a set of input examples, runs your Claude app against each, and grades the outputs. Trust is part of the goal too, which is why the workflow stops for your approval of the inputs and of the grading method before it builds on them.